**Q: We run Claude Code through Amazon Bedrock. I still have to set `CLAUDE_CODE_ENABLE_AUTO_MODE` before auto mode works there, don't I?**

No, that requirement ended with Claude Code 2.1.207. That release made auto mode, one of Claude Code's permission modes, available on Bedrock, Vertex AI and Foundry without the `CLAUDE_CODE_ENABLE_AUTO_MODE` opt-in. On those three providers, the environment variable is no longer what makes the mode available.

If you would rather not have auto mode, the control is now a setting that switches it off: use `disableAutoMode` in your Claude Code settings.